Token Weather, a mod in the anthropics/claude-code-playground repository, has two requirements. It needs Claude Code 2.1.287 or later, where mods load by default, and it needs a terminal, because the `AbovePrompt` component it draws into appears on the terminal surface only. No environment variables or configuration are needed. The mod was built and tested on Claude Code 2.1.280, and `claude plugin validate` passes on 2.1.285.